The dental reminder example from Claude Academy shows how a thin Claude Platform prompt leads to unwanted content. The prompt was "Write a reminder for this appointment." plus four lines of data. Claude's reply included "Root canal (second visit)", which other people could see on the patient's locked phone, and tips on eating and arriving early, which are advice that should come from the dentist. The prompt never said that others could see the text, and it never said what the reminder should cover.